**I'm new to deploying Claude Desktop on third-party (3P). When people say "configuration on the device", where do the settings actually sit?**

They can sit in any of three places: an MDM (mobile device management) profile or registry policy, the local configuration file, or a bootstrap server that the device points to. Claude Desktop on 3P reads its configuration at launch, or, if you run a bootstrap server, fetches it from that server.

The MDM profile has two possible jobs in this model. It can carry the full configuration, or it can carry the bootstrap keys, so that the app fetches its configuration from your bootstrap server instead.